An Admin API key has limited reach in the Anthropic Terraform provider (`anthropics/anthropic`, beta) on the Claude API. Among the main organization types, it covers three: `anthropic_workspace`, `anthropic_workspace_member` and `anthropic_external_key`. It does not cover `anthropic_service_account`, `anthropic_workspace_service_account`, `anthropic_federation_issuer`, `anthropic_federation_rule` or `anthropic_federation_rule_workspace`. A configuration that contains service account or federation resources needs a login or federation profile with `org:admin`.